Text placed in `instructions` (`Instructions` in C# and Go) on an Update Bundle request becomes the Claude Tag Bundle's instructions exactly as sent. The API trims nothing, so surrounding white space is stored too. The text must fit in 10,000 bytes of UTF-8, a limit counted in bytes and not in characters, and longer text returns `400`. Update Bundle is part of the Claude Tag API, which is in beta and available to Claude Enterprise organizations only.